Each move in a model × effort walk, where a Claude app is tried at one combination of model and effort after another, should be followed by a fresh look at cache health. The same applies to any single model or effort decision, however good the cache looked at setup. The reason lies in two scoping facts about Claude prompt caching: the cache is kept per model, and the rendered prompt on the Messages API is shaped by the top-level effort.